Giving an agent most of the built-in tools while withholding a few works by subtraction in Claude Managed Agents. The developer starts from the toolset switched on, then names each unwanted tool. In the agent creation request (beta header `managed-agents-2026-04-01`), the starting point is `"enabled": true` within `default_config` of the `agent_toolset_20260401` entry, and every withheld tool appears in `configs` with `"enabled": false`.

```json
{
  "type": "agent_toolset_20260401",
  "default_config": { "enabled": true, "permission_policy": { "type": "auto" } },
  "configs": [
    { "name": "bash", "enabled": false },
    { "name": "web_fetch", "enabled": false },
    { "name": "web_search", "enabled": false }
  ]
}
```